The Tray iPaaS plugin, according to its Claude marketplace listing, supports three tasks that users can carry out "without leaving your AI IDE": researching connectors, configuring authentication, and testing integrations. IDE is short for integrated development environment, the editor in which a developer works. The listing also states that Tray iPaaS is meant for Tray workspaces in the US region.